When an MCP (Model Context Protocol) server serves an Agent Skill file by file, the folders are resources too. The root `skill://pdf-processing` is one, `skill://pdf-processing/templates` is another, and so is any deeper level. What marks them is the `mimeType` value `inode/directory`:

```json
{
  "uri": "skill://pdf-processing/templates/regional",
  "name": "regional",
  "mimeType": "inode/directory"
}
```

SEP-2640, the Final Skills Extension proposal created 2026-04-23, calls a resource with that type a directory resource.